**The `launch-demos/` directory in claude-code-playground**

`launch-demos/` is a directory of the GitHub repository anthropics/claude-code-playground, a collection of Claude Code setups, skills and demos maintained by the Anthropic DevRel team. It holds demos that were shown at model launches. Each one comes with the exact prompt and setup, so that a reader can reproduce it. The repository is not an official Anthropic product, and its entries are provided as-is, with no support and no guarantee that they still work.